Beta is the status to plan around when a Google Cloud or Microsoft Foundry application asks Claude for a conversation summary at a time it controls. Such requests go through the Messages API, the API listed for the feature on Claude Models on Google Cloud (either management option) and Microsoft Foundry (either hosting option), and they include the `compact-2026-09-04` beta header. It works on select models, under the name on-demand compaction.